Changing the model ID doesn't finish an upgrade from Claude Mythos 5.1 to Claude Mythos 5.2. Effort levels have to be swept again, cost and latency re-baselined, and inherited system prompts, skills and other instructions checked for design aimed at earlier models. Response parsing needs attention too: for a declined request, look at `stop_details.category` ahead of the content. The signal for that case is `stop_reason: "refusal"`.